**I live in the terminal. Can Claude's Resend plugin work from the command line, and could it send a .tsx template I already built with React Email?**

Yes on both counts. The Resend plugin in the Claude plugin marketplace includes the `resend-cli` skill, which operates the Resend platform from the terminal. Sending emails is one of its functions, and that includes React Email `.tsx` templates, which are sent via the `--react-email` flag.

Beyond sending, `resend-cli` manages several parts of the Resend platform, among them domains, contacts, broadcasts, templates, webhooks, API keys and logs. For building a template with React components in the first place, the plugin has a separate skill called `react-email`.